The package `com.anthropic.models.messages` in the Anthropic SDK for Java contains the classes `Message`, `MessageCreateParams` and `Model`. `MessageCreateParams` holds the parameters of a message request to the Claude API, `Model` supplies constants such as `Model.CLAUDE_OPUS_5_6` for choosing the model, and `Message` is what the request returns. Each is imported by its full name:

```java
import com.anthropic.models.messages.Message;
import com.anthropic.models.messages.MessageCreateParams;
import com.anthropic.models.messages.Model;
```